Box and Datasite are Claude's MCP connectors for deal rooms and transaction documents. The Box connector lets Claude search and access files, query documents, create or update content and extract metadata fields, while enforcing existing Box security and access policies. The Datasite connector links Claude to a Datasite virtual data room, a secure workspace used for M&A deals, to set up folder structures, invite users, search documents, track buyer Q&A and audit data room readiness.